A developer at a translation agency handles all streamed output from Claude in one Ruby event loop. Once the full reply is ready, he wants to hand it to the next step from inside that same loop. His current approach sets a flag and checks it after the loop ends.

In the Anthropic Ruby SDK, `Anthropic::Streaming::MessageStopEvent` marks that moment. While a `MessageStream` from `client.messages.stream` is being iterated, this event is yielded when a full `Message` object has been accumulated, and the message is available as `event.message`.

```ruby
stream.each do |event|
  case event
  when Anthropic::Streaming::TextEvent
    print(event.text)
  when Anthropic::Streaming::MessageStopEvent
    queue_for_review(event.message)   # his own method
  end
end
```

The `TextEvent` branch prints text as it arrives, and the `MessageStopEvent` branch receives the whole `Message`, which makes the flag unnecessary.